Anthropic's Model deprecations page, at https://platform.claude.com/docs/en/about-claude/model-deprecations, shows all API deprecations and names recommended replacement models. It exists because retirement is a regular part of the Claude model lifecycle: Anthropic retires older models as safer and more capable ones launch. A developer whose code names a specific Claude model can read the page to see whether that model is deprecated and which model Anthropic recommends in its place.